**`client.beta().organization().api_keys()` in the Anthropic Rust SDK**

`client.beta().organization().api_keys()` is the beta accessor for an organization's API keys in the Anthropic Rust SDK. Its methods are `retrieve`, `update` and `list`. Awaiting `retrieve` or `update` returns a `BetaApiKey`, and awaiting `list` returns `Page<BetaApiKey>`. The accessor can't create or delete an API key, since it has no method for either action.

```text
retrieve(ApiKeyRetrieveParams)  GET  /v1/organizations/api_keys/{api_key_id}
update(ApiKeyUpdateParams)      POST /v1/organizations/api_keys/{api_key_id}
list(ApiKeyListParams)          GET  /v1/organizations/api_keys
```